**A member saved new instructions, yet the API still shows `null`**

A colleague says she updated her **Instructions for Claude** yesterday, but `GET /v1/compliance/organizations/{org_uuid}/user_preferences` leaves her out, and adding `include_unset=true` shows `null` for `conversation_preferences` and `cowork_global_instructions`. This beta Claude Compliance API endpoint, limited to Claude Enterprise organizations, gives exactly that result for some members no matter what they save afterward. Their entries look the same as those of people who set nothing, so don't read a gap or a `null` as proof of no instructions. The members in question are those with withheld instructions.